**Do `roles` entries still protect me if I use my own authorization service?**

*We replaced the built-in roles on our self-hosted Claude Managed Agents server with an in-house authorization service. Sign-in is through Google, and I left a locked-down `roles` list in place as a safety net.*

That list isn't acting as a safety net. Once your own authorization service takes the place of the built-in roles, the server no longer reads `roles` from the issuer entry.

This is significant with Google, GitHub Actions, or any provider that signs all customers' tokens under one issuer URL, because outsiders can get a token for your audience. Normally the `roles` entries are what turn them away. In your setup that job moves to your authorization service, which has to refuse outsiders on its own.